**Compartment ID: ordering rule for a workspace-limited key**

The compartment ID is the value by which an AWS KMS key policy names a Claude workspace that may use a customer-managed encryption key (CMEK). On a key limited to specific workspaces, timing matters: the policy must already contain the workspace's compartment ID when the key is attached to that workspace. A workspace that doesn't exist yet is therefore created without the key, listed in the policy, and given the key afterward.